Trace context and baggage each have their own OpenTelemetry propagator, and the tracing setup for the Anthropic TypeScript SDK registers both in a single global call. To do that, list the pair in an array and pass the array to a wrapper object. Imports are split across two packages: `@opentelemetry/api` supplies `propagation`, and `@opentelemetry/core` supplies `W3CTraceContextPropagator`, `W3CBaggagePropagator` and the wrapper, `CompositePropagator`.

```typescript
const propagators = [new W3CTraceContextPropagator(), new W3CBaggagePropagator()];
propagation.setGlobalPropagator(new CompositePropagator({ propagators }));
```